**I was about to build a little terminal UI for watching Claude Managed Agents sessions. Does something like that already exist?**

It does. The Anthropic CLI, invoked as `ant`, includes `ant beta:sessions connect`, an interactive session viewer that you run from the terminal. The viewer has keybindings, and it shows a prompt that lets you allow or deny tool calls.

The subcommand is spelled with the `beta:` prefix, as `beta:sessions`, followed by `connect`. The same command also accepts `--web`, which gives you a local viewer for the session, and that viewer has its own rules about its URL and lifetime.